On Monday a sales director sent three deals to the legal department. By Thursday his account executives are asking when their paperwork will move, and he does not know who is holding what.

The Chamelio connector for Claude can answer this if his company's legal team works in Chamelio, a platform built for in-house legal teams. Through the connector, Claude can show which tasks are in progress, what step each one is waiting on, and who is involved. Chamelio's marketplace listing gives a prompt of this kind: "which NDA requests are still waiting on legal review?" The director can ask a similar question about his three deals, then tell each account executive the step that the request is waiting on and the people involved in it.